Marisa, a grant writer at a literacy nonprofit, used Claude to draft parts of a funding proposal. She wants the board to know this, but her first idea, a footnote saying "written with help from a chatbot," seems to leave out her own part in the work.

What she needs is an AI diligence statement. It openly acknowledges the role AI played in a piece of work and pairs that acknowledgment with the author's commitment to take responsibility for the final output. It works like the "methods section" of a research paper, applied to AI collaboration. Marisa's statement would answer three questions: what Claude did (drafted the background and needs sections), what she did (rewrote them around the program's real results), and how she verified the result (checked each figure against the nonprofit's records). It would close by saying that she stands behind the proposal.